A district technology lead is adapting Anthropic's teacher skills for a setup where the standards connector may not be attached. She wants to know whether leveling a geometry lesson simply stops when that connection is missing.

The `k12-lesson-differentiation` skill gives two paths in its math reference, both part of Step 2, "Ground in standards", in SKILL.md. If the Learning Commons Knowledge Graph is connected, Claude uses the Math section of `references/learning-commons-kg.md`. The Knowledge Graph is a Claude connector, included for all teachers using Claude for Teachers, that gives access to academic standards across all 50 states and the progressions beneath them. If it is not connected, Claude is told to proceed from best knowledge and add the disclaimer footer to the teacher plan. The work continues in her setup, and the teacher plan carries that footer.